**The closer rule (QuickDesign narrative-arc reference)**

For the closer, the final segment of a multi-segment video, the QuickDesign skill's narrative-arc reference (anthropics/claude-plugins-community repository) sets one prohibition and one requirement. Claude is never to reuse a "final pose" reference image, one in which the subject is already at rest in the ending position. It is always to use an action-loaded reference, showing the subject mid-gesture such as pointing or mid-stride, together with motion-verb action lines. The reference's sample line is "She lowers her hand from the wall, takes a small step back, and gives a soft shrug-smile".